**Worked Example: A Two-Segment Seedance Product Video with the QuickDesign Skill**

Suppose a user asks Claude, working through the QuickDesign skill, for a creator-style video in two segments. A speaker holds a boxed product and talks to the camera, and the reference image shows printed words on the packaging. The video is made with Seedance reference-to-video (R2V), which the QuickDesign README lists under Seedance 2.0. The user has not asked for music or captions.

Claude's plan summary shows two flags, which the skill says the user can flip:

```
music: off
subtitles: off
```

The first segment's prompt contains quoted speech and is run with `--generate-audio`. Claude adds the skill's two suppression sentences, one for audio scope and one for visual scope, which stop the automatic music bed and the burned-in captions. Because the packaging carries words, a further pin is added. The skill's authors note that Seedance sometimes redraws text from a reference image as a caption-style overlay, and the pin is their fix.

```
The speaker holds the box and says "I use this every morning."
No music score. No subtitles or on-screen text.
Only the text that exists in @Image1 itself — no additional text overlays.
```

For the second segment, `--reference-audio` provides voice continuity. That flag does not bring the music and subtitle suppression along with it, so the skill requires both sentences in every segment's prompt. This segment uses the same packaging image, so the pin appears again as well.

```
The speaker turns the box and says "Here is why I kept buying it."
No music score. No subtitles or on-screen text.
Only the text that exists in @Image1 itself — no additional text overlays.
```